A locksmith-dispatch service moved to v1.0 of the Claude Python SDK and broke in two spots. The worker that reaches Claude through Amazon Bedrock raises an error on a machine where nobody ever chose a region. An async handler that reads raw responses no longer gets its parsed message.

Both symptoms match behavior changes in Python SDK v1.0, released August 20, 2026. `AnthropicBedrock` had defaulted to `us-east-1` when no AWS region was configured, and v1.0 raised an error instead. The fix is to configure a region explicitly, and `us-east-1` keeps the region the worker used before.

On the async client, results from `.with_raw_response` needed an awaited parse:

```python
message = await response.parse()
```

Here `response` is the result of a `.with_raw_response` call on the async client. The developer searches the async code for `parse()` calls on such results and adds `await` to each.